**Preventing bookings in a coworker's name**

A staff member asks Claude to reserve a meeting room under a colleague's name, and the MCP server accepts it. This can happen when the server is protected by an API key, a long password that doesn't identify a person, and learns the user's name only from a tool input that Claude fills in. To identify people reliably, the server should take the identity from a secret issued to one person after they sign in. That secret is the access token, provided by the OAuth sign-in option.